**Q: Tasks are part of core MCP, so every client should work with them out of the box, correct?**

Not correct. MCP Tasks, which provides asynchronous execution for long-running operations, is an extension to the core MCP specification. Its specification lives in the modelcontextprotocol/ext-tasks GitHub repository (https://github.com/modelcontextprotocol/ext-tasks), and host support varies by client. The MCP client matrix lists extension support across clients.

Both parties must opt in explicitly, through the standard MCP extension negotiation mechanism. A client declares `io.modelcontextprotocol/tasks` in the `extensions` field of the `io.modelcontextprotocol/clientCapabilities` that it sends in each request's `_meta`. A server advertises the extension in the capabilities returned by `server/discover`. A server must never return a task to a client that didn't declare support.